**Switching an agent's persona halfway through a session**

*Our coding agent on Claude Managed Agents starts out as a brainstorming partner, and later we want it to act as a strict reviewer. Some of the review rules only get loaded from our backend after the session has begun. What's the intended mechanism?*

A `system.message` event is built for this. Use it whenever the agent needs updated system-level guidance while a session is underway. Typical cases are a different persona, revised constraints, and context fetched at runtime, and your scenario covers all three: the reviewer role, the stricter rules, and the data from your backend.

The guidance applies to the accompanying turn and every later one. Confirm first that the agent's primary model supports mid-conversation system messages, because the API rejects the event otherwise. Managed Agents is currently in beta.